**Q: Daloopa plugin for Claude: six skills, correct?**

Correct. Under "What's included," the Daloopa plugin's listing in the Claude marketplace names six skills:

- `build-model` builds a multi-tab Excel financial model.
- `bull-bear` gives a bull/bear/base case scenario framework for a given company.
- `capital-allocation` does a deep dive into capital deployment, buybacks, dividends and shareholder yield.
- `comp-sheet` builds an industry comp sheet Excel model with deep operational KPIs (key performance indicators).
- `comps` performs trading comparables analysis with peer multiples and implied valuation.
- `dcf` performs discounted cash flow valuation with sensitivity analysis.

The listing describes the set as financial analysis skills powered by Daloopa's institutional-grade data.